**Sign in on the web (Claude Science desktop app)**

**Sign in on the web** is the button for signing in when the Claude Science desktop app runs in its own window on Windows or on a Mac. After you click it and confirm with **Continue**, the app opens claude.ai in your default browser. You approve the sign-in there, and the app carries on in its window. Sign-in uses a Claude account and needs no API key. Access to the standalone app ended on December 16, 2026, or January 8, 2027 for Enterprise.